**Choosing which tunnel's certificates to list**

Certificates are listed one MCP tunnel at a time, so a request has to say which tunnel it means. In the deprecated Admin API beta endpoint List Tunnel Certificates, which `/v1/tunnels` on the Claude API supersedes, the tunnel's ID goes into the URL itself: `GET /v1/organizations/tunnels/{tunnel_id}/certificates`. An ID is a string that looks like `tnl_01Hx9Kp2RtQvMn3sWbYdLcF8`. The placeholder it fills, and the only parameter in the path, is `tunnel_id`.